**Surely a free-form project tag key, the kind that takes any value, has no list-related errors to worry about?**

It has two, both with status `400` in the Claude Admin API for project tags (beta).

The first is `tag_key_not_list`. Because the key takes any value, you can't list its values or add to them. Skip that step and set the value on the project without adding it.

The second is `tag_value_archived`. A key that takes any value can still keep a list, and when the value that you send is archived on that list, the API rejects it. Use another value.

Both codes are in `error.details.error_code`. If your code treats every tag key the same way, `tag_key_not_list` tells you that this key needs no add step.